Claude for Foundation Models is a Swift package, currently in beta, that adds Claude to Apple's Foundation Models framework as a server-side language model. Developers building apps for Apple platforms use it to reach Claude through that framework. The code is hosted in the GitHub repository at github.com/anthropics/ClaudeForFoundationModels.